What a tool does decides which hints it must carry for a Claude connector directory submission. Reaching an external system calls for `openWorldHint: true`, writing calls for `destructiveHint` / `idempotentHint`, and fetching or searching calls for `readOnlyHint: true`. Whatever its behavior, each tool also needs `annotations.title`. The `build-mcp-app` skill in the `mcp-server-dev` plugin lists this under "Tool annotations" in `directory-checklist.md`, where every item is a hard review criterion.